Copying a line from the PHP team's Slack tool into a Java service, a developer at a parking app company types `environmentID` and finds that the spelling doesn't match.

The Claude Tag API (beta, Claude Enterprise organizations only) names its multi-word settings differently in each SDK. The setting for where sessions run, `environment_id`, is `environmentId` in Java but `environmentID` in PHP, which is the one-letter difference behind the mismatch. C# and Go use `EnvironmentID`.

The other two multi-word settings are more uniform. `guest_policy`, which controls what Claude does while a Slack guest is in the channel, is `guestPolicy` in both Java and PHP and `GuestPolicy` in C# and Go. `reply_mode`, which controls how Claude takes part in the channel, is `replyMode` in Java and PHP and `ReplyMode` in C# and Go.